**Green results with nothing to check**

If no thinking block ever reaches the Claude API, a test has nothing to validate and passes anyway. That happens when the session had no thinking or your code removes all of it. A pass is just as empty on a model without preserved thinking (`claude-mythos-5-2` is one that has it), or when you left out the beta header `thinking-binding-controls-2026-08-01` and the model might let failing blocks through silently. Even a meaningful pass covers only the blocks checked in those sessions. The signal of such a pass is no error and no `prefix_binding_mismatch` entry.